Drawings in Claude Desktop 20.3155.0 or later on third-party (3P) load libraries, maps, and fonts from six sites: `cdnjs.cloudflare.com`, `cdn.jsdelivr.net`, `unpkg.com`, `esm.sh`, `fonts.googleapis.com`, and `fonts.gstatic.com`. They do so where `allowedEgressHosts`, the agent egress allowlist, allows these sites. The perimeter firewall is an independent boundary, so it must allow the six hosts too. A site that the key permits isn't reachable if the firewall blocks it.